Signing up for the Claude Pro plan as a new user begins with creating a Claude account. Open claude.ai in a web browser. From there you have two ways in: type your email address and click "Continue with email", or, if it applies to you, click "Continue with Google". Creating the account also requires a phone number from one of Anthropic's supported locations. The upgrade to Pro comes after the account exists.